**Trading some score for lower research cost**

A cost reduction of 10–33 percent on document and research tasks, along with less needless research, is what Anthropic measured for Claude Opus 5.6 with one system prompt addition. The trade-off was slightly lower scores on web research and workflow evaluations. Developers should check quality on their own workloads and leave the addition out of coding prompts. It is the text for keeping research focused, which opens the system prompt:

```text
Keep each tool output small. Use narrow search terms and print only the few lines or the one section you need. Widen only if the first look misses. The reader sees only your final answer, not your research, so anything you found and left out is lost to them.
```